A business analyst compared two reports on Claude Code plugin usage at her company and found they disagreed. One listed a community plugin by name; the other folded it into a group labeled `third-party`. She wanted to know which report was wrong.

Neither was. The first came from the Claude Code Analytics API, where plugins from the official and community marketplace tiers are reported by name and every other plugin is reported as `third-party`. The second came from the OpenTelemetry plugin loaded event exported to the company's backend, which draws the line differently: only official-tier names appear as they are, while community and third-party tier names become `third-party` unless `OTEL_LOG_TOOL_DETAILS=1` is set. A community plugin is therefore named in the Analytics API and masked by default in the loaded event, so the `third-party` label covers different plugins in each report.